**Decision Guide: Which Audit Tier Fits Your Eval Case Set?**

When checking an eval for a Claude API project, the harness (the scaffolding that runs cases) and the grader are ordinary code, and you can read both from start to finish. The case set is different. It may contain hundreds of items, too many to read inline, so it is audited in three tiers.

| Tier | Method | Coverage | When |
|---|---|---|---|
| 1 | Programmatic checks in a short script | Every case | Any set size |
| 2 | Close read with per-case checks | Twenty to fifty sampled cases | When judging individual case quality |
| 3 | Per-case LLM auditor | One isolated model call per case | Sets beyond a few hundred items |

**Do you suspect skew, duplicates, truncation or broken rows?** Tier 1 finds these cheaply and exhaustively. The script loads all cases and reports exact- and near-duplicate rate, label or category balance, distributions of prompt length and expected-answer length, schema validity with missing-field counts, and rows that are obviously malformed.

**Do you need judgment on what the cases ask?** Use tier 2. If cases have a `tags[0]` value, stratify the sample across it. If they do not, draw uniformly at random. Ask the eval's owner to read a few raw cases too, since a second pair of human eyes notices what checklists miss.

**Is the set larger than a few hundred items?** Tier 3 sends each case to a model with a tight audit prompt, collects a structured verdict and aggregates the verdicts. Expect roughly N cheap-model calls for N cases, and get agreement on that spend before running it.